The `/matter-update` skill in Anthropic's litigation-legal plugin ties its materiality check to both risk changes and regulator activity. For a risk re-assessment, where severity or likelihood changed, its prompt is: "Risk moved. Materiality should track. Current: `[current]`. Reclassify?" For a regulatory or enforcement development, the prompt is: "Regulator action (subpoena, CID, enforcement notice) usually triggers disclosure analysis. Current: `[current]`. Change?" In both, `[current]` is the value presently recorded in the matter's `materiality` field.